**Lifetime of tokens from workload authorization grants**

Workload authorization grants (beta) give each agent in self-hosted Claude Managed Agents an OAuth access token. Such a token can keep working until it expires, even after revocation. Your servers reuse a session's token until it nears expiry, for an hour at most. During that period, the session can miss changes made at the authorization server.